`anthropic-version` is a request header accepted by the List Workspace Members endpoint, which belongs to the beta organization endpoints of the Claude API. The header takes a string and is marked optional for this endpoint. Anthropic's example request for listing a Workspace's members includes it with the value `2026-10-21`, written in curl as follows:

```bash
-H 'anthropic-version: 2026-10-21'
```